Say one function in your back end builds every Claude API request for a customer named Acme, and you want a token count before sending. The built request already includes the field for Linked billing, the beta feature that lets Acme's own Claude organization pay for the usage. You can leave that field, `billing_policy`, exactly where it is. Send the request with the beta header `user-profiles-billing-2026-10-01` to `/v1/messages/count_tokens`, which accepts the field under that header and ignores it.